Lena's company reaches Claude through AWS, and her shell holds AWS credentials rather than an Anthropic API key. She wants to see the revisions of one skill, but the command a friend sent her uses a bearer token and `api.anthropic.com`.

On Claude Platform on AWS, the List Skill Versions request goes to a regional AWS host and is signed with SigV4, which curl handles through `--aws-sigv4`:

```bash
curl https://aws-external-anthropic.$AWS_REGION.api.aws/v1/skills/$SKILL_ID/versions \
    -H 'anthropic-version: 2026-10-21' \
    --aws-sigv4 "aws:amz:$AWS_REGION:aws-external-anthropic" \
    --user "$AWS_ACCESS_KEY_ID:$AWS_SECRET_ACCESS_KEY" \
    -H "x-amz-security-token: $AWS_SESSION_TOKEN" \
    -H "anthropic-workspace-id: $ANTHROPIC_AWS_WORKSPACE_ID"
```

The region appears twice, in the host name and in the signing string. The access key ID and secret go into `--user`, the session token goes into `x-amz-security-token`, and the workspace ID goes into `anthropic-workspace-id`. The path, `/v1/skills/$SKILL_ID/versions`, is the same as on the Claude API.